A legal operations engineer at an insurance company keeps asking employees to copy their conversations with Claude Cowork and Claude Code into shared folders, so that reviewers can read them during a dispute. The copies arrive late and incomplete.

The session endpoints of the Compliance API on Claude Platform are built for this job. They list the sessions that users run in Claude apps and agents, Cowork and Claude Code among them, and expose the transcripts to compliance reviewers. Two uses are supported: eDiscovery (electronic discovery) exports, which match this engineer's need, and data loss prevention (DLP) enforcement.

Access has a condition: only Claude Enterprise organizations can use these endpoints, and coverage of some products is in beta. With an Enterprise organization, the engineer calls them using a Compliance Access Key that carries the `read:compliance_user_data` scope.